A photo on your phone can end up inside a file that Claude builds on your computer. Attach it in the Claude app for iOS or Android while connected to a local Claude Code session through Remote Control. The image is visible to Claude in the message itself, and Claude is given the path of a copy that Claude Code stores under `~/.claude/uploads/`. Attachments that aren't photos take another route: Claude Code downloads them to the computer, and Claude receives them as `@` file references.